**Why must the store's path be absent beforehand?**

Question: I hear you shouldn't mount anything at `/mnt/memory/user-preferences` before a self-hosted Claude Managed Agents session starts. Even a read-only volume? It can't overwrite anything.

Answer: Even that. The worker, which downloads memory stores into the sandbox, creates each store's `mount_path` directory itself when it claims a session and removes it when it finishes. If anything already exists at that path, it fails the work item. A read-only volume mount places a directory there, which triggers the failure. On a Linux host, prepare only the parent, writable by the worker's user:

```bash
sudo mkdir -p /mnt/memory && sudo chown "$USER" /mnt/memory
```

That command isn't for macOS, which needs a different host setup. Memory stores in self-hosted sandboxes are in beta.